`claude plugin validate .` is the check that a Claude Code plugin author runs after adding `.claude-plugin/marketplace.json` to a repository. That file is the marketplace, the JSON catalog that lists the plugin so other people can install it by name. Run the command in your shell, inside the repository, and do it before you push.

```bash
claude plugin validate .
```